Two items appear under "What's included" on the Claude marketplace page for a local cryptographic inventory plugin. One carries the label "Runs on your computer," and the other is named pqc-scan. The component that runs on the user's own machine is called Qrp, which is also the name of the whole plugin that bundles the pair.